**Where should a support bot's persona live versus its late-arriving rules?**

*New to the Claude Messages API. My bot has a fixed persona, plus rules that show up later, like a session deadline. Do I have to pick one mechanism for all of it?*

You can use both in the same request. Put the persona in the top-level `system` field, which is the right home for anything meant to hold across the whole conversation. Keep mid-conversation system messages (`role: "system"` entries inside `messages`, on supported models like `claude-opus-5-6`) for two cases: an instruction that only matters later on, and an instruction you want to add without invalidating the cached prefix. The deadline fits the second mechanism. Rewriting the top-level `system` field to include it would change the start of the prompt and miss the prompt cache for everything after it.